A consultant setting up documentation for a client's warehouse has to choose between one enormous file and several smaller ones, and needs names for them. The domain template in the data-context-extractor skill of Anthropic's Data Analyst plugin recommends creating a separate file for each common domain, a domain being one subject area of the company's data. It suggests seven:

```
revenue.md
users.md
product.md
growth.md
sales.md
marketing.md
support.md
```

These are offered as common domains to document. The consultant creates a separate Markdown file for each domain she takes on and builds every one from the same template, so each file holds that domain's tables, metrics and query patterns under the same headings.